**Since Claude in Microsoft Foundry is hosted on Azure, Microsoft must be the one running the model and processing the data, correct?**

No, both roles belong to Anthropic. In the changelog entry announcing general availability of Claude in Microsoft Foundry, hosted on Azure, Anthropic states: "Anthropic operates the inference and is the data processor." Inference is the work of running the model on a request to generate its response. Azure provides the hosting, and customers use their existing Azure authentication, billing, and governance controls, but the company that operates inference and acts as data processor for Claude hosted on Azure is Anthropic.